Claude Haiku 5.5 has one price for prompts up to 100,000 tokens and another for prompts over that size, and cached tokens are part of the count: on any model priced by prompt length, both cache writes and cache reads add to a request's prompt length. A request that also falls under the Batch API discount, data residency or long context pricing gets those adjustments together with the prompt caching multipliers, because they stack.